A resume loop that assumes every paused response includes a token will break on some responses. Three stop reasons, `pause_turn`, `server_timeout` and `max_tokens`, can arrive without one. The loop should read the type inside `stop_details.resumption` first and use a token only when that type is `available`. Any other type at those stop reasons, such as `unavailable`, means the response carries no token, and further types may be introduced. These cases are called stops with no token in Resumable Messages, the Claude API beta whose header is `resumption-2026-10-08`.